Jonas is designing a database table to mirror the edit history of the notes his company's agents keep. Before writing the schema, he wants the exact list of fields each history entry carries.

The entries come from List Memory Versions on Amazon Bedrock, a beta endpoint of the Claude API. Every object in its `data` array has `type: "memory_version"` and twelve further fields. For identity there are `id`, `memory_id` and `memory_store_id`. The text is described by `content`, `content_sha256` and `content_size_bytes`. The change itself is captured in `operation`, `path`, `created_at` and `created_by`, and redaction in `redacted_at` and `redacted_by`.

Several columns must allow nulls. The three content fields are `null` for a `deleted` operation or a redacted version, and `content` is also `null` under `view=basic`. `path` is `null` when redacted, while `redacted_at` and `redacted_by` are `null` until a redaction happens.